**Lovable: a timeline from side project to $400 million ARR**

Lovable is a software startup whose product turns a plain-language description of an app into production-grade software. This timeline follows Anthropic's customer case study on the company.

**Early 2023.** Anton Osika, now Lovable's CEO and co-founder, built a weekend side project to help developers move faster with AI and posted it to GitHub as an open-source experiment. It went viral, but the people who showed up to use it weren't the developers he had built it for.

**A few days later.** Osika woke up convinced that building software would involve "a completely new type of interface." He and co-founder Fabian Hedin mapped out what became Lovable.

**November 2024.** Lovable launched.

**12 months after launch.** The company reached $200 million in annualized recurring revenue (ARR), which is recurring revenue expressed as a yearly figure.

**When the case study was written.** ARR stood at $400 million.

Two other sequences in the story come in order but without dates. The first concerns the product. Its first version took instructions and carried them out, and chat-based planning came later, letting people work through what to build and how to structure it before any code is written. As that layer matured, Osika said, "We start seeing Lovable more as a co-founder than an AI software engineer."

The second concerns Claude models. Product lead Alexandre Pesant named two turning points: "Claude Sonnet 3.5 was the first model that made agents work," and "Claude Opus 4.5 was the next big step change in reliability on long-horizon tasks, unlocking a new class of projects."